**Five mistaken assumptions about Claude for Excel's safeguards and records**

Claude for Excel is an Excel add-in for Pro, Max, Team, and Enterprise plans. Each statement below is wrong, and the correction follows it.

**"Our custom retention settings carry over to the add-in."** They do not. Claude for Excel does not inherit custom data retention settings that an organization may have set. Inputs and outputs are removed from the backend within 30 days of receipt or generation, with exceptions laid out in the privacy article "How long do you store my organization's data?".

**"Nothing remains the moment deletion happens."** A cache holds the data for a number of hours after deletion. Its purpose is to let users get at context in recently closed workbooks.

**"Sessions will show up in our Enterprise audit logs."** Activity in Claude for Excel is left out of Enterprise audit logs. The Compliance API is a separate feature, and it does include these sessions for Enterprise organizations that have enabled it.

**"Compliance API coverage needs new keys."** No additional setup is required. An Enterprise organization with the Compliance API enabled uses the same Compliance Access Keys for Claude for Excel sessions.

**"The add-in silently replaces whatever is in a cell."** Overwrite protection makes Claude for Excel warn you before it overwrites existing data, which guards against losing data by accident. You are also asked to confirm risky operations before they run. Read those confirmations carefully, especially for files from external sources, which can contain prompt injections: hidden instructions that try to trick the add-in into unintended actions.